Using headphones is the advised fix for echo in a Zoom Video SDK session, since the echo may come from speaker feedback. When other participants cannot hear a user, microphone permission is the likely place to look, and the suggested step is requesting mic permission. Both pieces of advice come from the Zoom plugin for Claude, whose Video SDK troubleshooting reference files them under "No Audio".